Three identical batches of labels came out of a candle maker's printer for a single order. The client starts a print when the agent asks for it, and starts another whenever the session reports that it needs action.

The session uses async tools in Claude Managed Agents (beta), which let an agent keep working while calls run. When nothing else is running and the client's tool is still busy, the session goes idle with `requires_action`, and `event_ids` carries the ID of the call's event:

```text
agent.custom_tool_use      E1
session.status_idle        requires_action, event_ids: [E1]
```

That idle event isn't a new request, and a later one can list `E1` again. The client should remember that it started `E1` at `agent.custom_tool_use`, run the call only once, and ignore idle events that list a call already in progress.